**A colleague told me Natoma only lets Claude look things up in our company systems, and that it can't actually change anything. Have I understood that correctly?**

No, that covers only half of what the plugin claims. According to Natoma's listing in the Claude marketplace, it connects Claude to your internal tools, enterprise apps and data for two purposes: searching knowledge and taking real-world actions. The listing gives three examples of such actions, which are updating CRMs (customer relationship management systems), approving PRs (pull requests) and resolving IT tickets. It also says that all of this happens from a single interface. Some of the listed tool names point to writing as well as reading, including editJiraIssue, addCommentToJiraIssue and insert-many.